**I know about regression to the mean. Setting that aside, what's the harm in feeding only my hardest eval cases to the analyzer that tunes my Claude API prompt?**

The fixes get aimed at the wrong target. In a hillclimb, the analyzer studies the train slice and proposes changes. When that slice is hand-picked from the worst-scoring cases, the analyzer sees nothing but pathological examples, so its fixes address the tail of the distribution and not the overall population your prompt has to serve. Give it a train slice drawn at random and stratified by `tags[0]`, from the same population as the test slice. It can still focus on the failures it finds there.